Most days a freelance game developer keeps five terminal tabs open, each running Claude Code on a different task. He clicks through them again and again to learn which one has finished and which has been sitting on a question for him.

Claude Code 2.1.295 added support for the Program Status Protocol, also identified as OSC 7501. Through it, a terminal can show which of three states Claude Code is in: working, waiting on the user, or done. The condition is on the terminal's side, because only terminals that implement the protocol can show the status. He therefore needs Claude Code 2.1.295 or later together with a terminal that implements OSC 7501.